**Fields of a key object in List API Keys**

The example response of List API Keys (`GET /v1/organizations/api_keys`, a beta Claude API endpoint) shows an API key object with eleven fields: `id`, `created_at`, `created_by`, `expires_at`, `key_type`, `name`, `partial_key_hint`, `principal`, `scope`, `status` and `type`. The `created_by` value is a nested object with its own `id` and `type`. An excerpt:

```json
{
  "id": "apikey_01BcDeFgHjKmNpQrStUvWxYz",
  "created_by": {
    "id": "user_01WxYzAbCdEfGhJkMnPqRsTu",
    "type": "user"
  },
  "key_type": "user",
  "name": "Developer Key",
  "status": "active",
  "type": "api_key"
}
```